**I keep mixing up the two scoping settings on env var vault credentials. Which does what, and which do I blame when the secret isn't swapped in?**

Think of "to whom" and "where in the request". On a Claude Managed Agents (beta) `environment_variable` credential, `allowed_hosts` inside `networking` picks the destination hosts for which the placeholder is replaced by the real secret. `injection_location` picks the request parts, `header` or `body`. The two are independent of each other.

When a third party receives the literal placeholder string, one of two things happened. Either the destination host isn't covered by the credential's `allowed_hosts`, or the placeholder sat in a location that is disabled for the credential. A placeholder in a disabled location is neither substituted nor removed, so it travels to the service unchanged. Compare the request's host and the placeholder's position against both settings.